**Q: Our integration logs the `id` field from the Claude Tag Detach Bundle response. Now I see `bundle_target_id` next to it. Are these two different identifiers, and which should we keep?**

They are one identifier under two names, and `bundle_target_id` is the one to keep. In the `BetaClaudeTagDeletedBundleTarget` object returned by this beta Claude API endpoint, `id` is deprecated in favor of `bundle_target_id`. The two always have the same value: the identifier the Bundle Target had before the Bundle was detached from its Slack channel or workspace. Switching your logging from `id` to `bundle_target_id` therefore changes nothing in the recorded values and moves the integration off the deprecated field.